**Why async tools need a hand-written loop**

Async tools on the Claude Messages API let an application answer a slow tool call immediately with a running result, a `tool_result` block whose `status` is `"running"`, and deliver the real outcome in a later `tool_result` for the same call. Claude keeps working in the meantime, and it calls the wait tool when it has nothing left to do or say. The feature needs no beta header of its own.

The tool runner in Anthropic's SDK cannot drive this exchange. It treats the wait tool as unknown and replies to a wait call with an error such as `Error: Tool 'wait' not found`. A tool function registered with the runner also has no way to return a running result. The application therefore calls the Messages API directly and owns the loop.

Owning the loop brings two duties. The first concerns when to stop. Claude may end its turn while a call is still running, for instance to give the user a report. A loop that exits on `end_turn`, or one written as `while stop_reason == "tool_use"`, quits at that moment and never delivers the outcome. The loop should instead wait for the result and send it in a new `user` message.

The second duty concerns failures. The SDK client retries twice by default, so a brief API overload can end the loop within seconds, and a `finally` block that cleans up then stops work that is still in progress. Raising the limit, for example to `max_retries=10`, guards against that.

Use the latest SDK version, which includes the types for the `status` field and the wait tool. An older installation may not have them.